**Where should a pipeline get the version ID it resends?**

Reading the plugin object and echoing its served version back looks convenient, but that value might be a version someone saved in claude.ai. A release pipeline on the Claude Enterprise Plugins API should store each version ID it sets. The stored ID is needed when a scan blocks tonight's build and nothing gets promoted: the pipeline resends it anyway, already served or not, since a successful request renews the pin through the API and cancels any wait. The request is `POST /v1/organizations/plugins/{plugin_id}` with the body `{"served_version_id": "<the stored ID>"}`.